**Could someone show working Python for cutting Voyage AI embeddings down to a smaller size? NumPy is fine.**

This example embeds with `voyage-code-4`, whose Matryoshka (coarse-to-fine) vectors have 1024 dimensions by default, and reduces them to 256.

```python
import voyageai
import numpy as np


def embd_normalize(v: np.ndarray) -> np.ndarray:
    row_norms = np.linalg.norm(v, axis=1, keepdims=True)
    if np.any(row_norms == 0):
        raise ValueError("Cannot normalize rows with a norm of zero.")
    return v / row_norms


texts = ["def add(a, b): return a + b", "SELECT * FROM orders"]
embd = voyageai.Client().embed(texts, model="voyage-code-4").embeddings

short_dim = 256
resized_embd = embd_normalize(np.array(embd)[:, :short_dim]).tolist()
```

The slice `[:, :short_dim]` keeps the leading 256 columns of each row. `embd_normalize` then divides every row by its Euclidean norm to restore unit length, and it raises a `ValueError` on a zero-norm row to avoid dividing by zero. The client reads your key from `VOYAGE_API_KEY`.